# How to run a simple eval of Claude on your own work

An eval (short for evaluation) is a systematic way to test how well Claude performs on a specific type of task that matters to you. A simple one shows where Claude adds the most value in your workflow, reveals tasks that need more context or examples, and builds confidence in Claude's outputs for recurring tasks. No complex infrastructure is required.

1. **Gather examples.** Collect 5-10 examples of a task you do regularly, such as emails you've written, reports you've created or analyses you've done.
2. **Create test prompts.** Write prompts that would generate similar outputs, and include the context you would naturally have when doing the work.
3. **Compare outputs.** Run the prompts and set Claude's responses beside your examples. Check whether Claude captured the key information, whether the tone and style are appropriate, and what is missing or could be improved.
4. **Refine your approach.** Adjust the prompts, add examples that show Claude what good looks like, or identify where human review is essential.

Tone can be one of the gaps that step 3 exposes, because Claude's default voice is helpful and professional and your own writing may sound different. Close the gap by naming the tone plainly ("Make this more conversational," or "This should sound authoritative and formal") or by including a sample written in the style you want.

Expect to revise. A first prompt rarely produces a perfect result, so treat Claude's first draft as a starting point: note what is working and what isn't, then refine.